If a tool reads a file containing a password during a Claude Code session on a user's machine, that password can appear in plain text in the session's transcript. The same holds for URLs and personal data in prompts, assistant replies and tool calls. Size truncation may shorten this content, but nothing hides it. Claude Enterprise organizations should therefore treat as sensitive whatever they pull from the Claude Compliance API route `GET /v1/compliance/apps/sessions/local/{session_id}/messages`.